**Decision guide: does Quarkus Agent fit the task?**

A developer browsing the Claude plugin marketplace can check the Quarkus Agent plugin against a task by asking four questions.

**Is the application a Quarkus application?** Quarkus Agent is described entirely in terms of Quarkus. Its stated purpose is to let an agent create Quarkus applications, manage them, and interact with them.

**Will an AI coding agent do the work?** The plugin takes the form of an MCP (Model Context Protocol) server, a server that supplies tools to an AI agent. AI coding agents are the audience that its listing names.

**Does the task match one of its tool areas?** The listing gives five. An agent starting a new project matches project scaffolding. An agent that has to look something up matches documentation search. Work involving dev mode matches the dev mode lifecycle tools. The two remaining areas are extension skills and the Dev MCP proxy.

**Does it matter who built the plugin?** The marketplace entry for Quarkus Agent reads "Made by Quarkus", and the plugin's source can be reached through the "View source" link on the same page.

A task that involves a Quarkus application, an AI coding agent, and one of those five tool areas falls within what the listing says Quarkus Agent provides.